A tool omitted from a custom list goes unanswered by a self-hosted Claude Managed Agents SDK worker (beta), so the list must include built-in tools such as bash alongside your own if the agent can call them. With no customization, `EnvironmentWorker` looks after the `AgentToolContext` and supplies the standard agent toolset. To replace that set, provide a function that takes the session's context, named `env` below, and returns all callable tools. The option is `tools`, or `ToolsFunc` in Go. This Python factory offers bash and nothing else:

```python
tools=lambda env: [beta_bash_tool(env)]
```